You may ask Claude Tag to do a task of yours in a Slack channel and need a tool that exists only on your own claude.ai account. Claude can use it for your task, but not until you allow it, and the permission covers your own tasks. The tools in question are your personal connectors. Apart from that case, the access Claude has in a channel session comes from the connections an admin attached to the channel.